**Added Docker Compose hosts and the MCP tunnel server certificate**

An added Docker Compose host in a Claude Enterprise MCP tunnel install gets its server certificate as a copy from the first host, so renewal is never run on it. When its certificate has expired or wasn't renewed, look at the first host: renew there if that certificate is due as well, and then copy the new one over. The setup component's renewal steps run only in a cluster or on the first host. Installs where you issue the certificate skip those steps, and you renew your own server certificate.